Nine models support progress updates, the beta Claude Platform feature in which Claude writes short notes between tool calls. The Fable models are `claude-fable-5-2`, `claude-fable-5-1` and `claude-fable-5`. The Mythos models are `claude-mythos-5-2` and `claude-mythos-5-1`. The Opus models are `claude-opus-5-6` and `claude-opus-5-5`, and the Sonnet models are `claude-sonnet-5-6` and `claude-sonnet-5-5`. Showing the notes requires the Messages API, `thinking.display` set to `"updates"`, and the `thinking-display-updates-2026-08-18` beta.